**What actually drives risk detection usage: seats, agents, or something else?**

*Trying to understand the unit here. In self-hosted Claude Managed Agents, what gets counted when risk detection runs?*

Sessions drive it. Risk detection works in checks, and usage follows from the sessions that each check reviews. There are two cases. The first check takes in sessions from the last 28 days. After that, a check runs daily and reviews the sessions that are new or have changed since the previous check. Every review is a call to Claude Haiku 5.5 through your server's inference provider, and that provider bills you for those calls. Agents matter indirectly, since an administrator can select fewer agents to review. Checks also stop at a daily spend limit of $2,000 USD at list prices.